**How to prepare a university course with Claude**

These steps draw on what Anthropic says Claude offers faculty in higher education. The order is a suggestion.

1. **Look at the Anthropic Academy resources.** Anthropic lists four for students, educators, and administrators: "AI Fluency: Framework & Foundations", "AI Fluency for educators", "Teaching AI Fluency", and "AI Fluency for students".

2. **Draft from what you know.** Anthropic says Claude helps faculty build richer course materials faster by starting from their expertise instead of a blank page. Use it to draft the syllabus and to design assignments that require original thinking.

3. **Anticipate the hard spots.** Before meeting the class, work through with Claude where students are likely to get stuck.

4. **Consider learning mode for students.** Anthropic likens Claude's learning mode to a good tutor, because it asks questions that lead users to find answers themselves. The company says students develop transferable skills this way. For your own research, it describes the benefit as a thinking partner able to hold the thread of a long conversation.

5. **Add Claude Code where the course involves computation.** Claude Code lets users write and debug research code in a terminal or IDE. It explains its reasoning as it works through analysis scripts, data pipelines, and computational problems, and Anthropic says it gives students across disciplines a collaborator to build understanding.

6. **Revise academic writing in Word.** Claude for Word operates inside the document. It helps structure arguments and tighten methodology sections, and it gives feedback on manuscripts or grant proposals. You review its edits as tracked revisions and accept, reject, or adjust them.